**Q: My code treats `async_tools.supported: true` as a green light and has no error path. Safe?**

Add the error path. In Claude's Models API, `async_tools.supported` reports whether a model supports async tools, the feature that lets you answer a slow tool call immediately and send the result later. A `true` value doesn't promise that every such request goes through.

A request with the `wait_20261101` tool, or with a `tool_result` block marked `status: "running"`, can still be rejected by the Claude API for another reason. One example is a tool call that can't be async. Another is a request from an organization that has HIPAA readiness enabled.